The `single-agent-loop` skill in Anthropic's single-agent-loop-kit repository includes templates tied to its steps. Step 0 (audit) uses `templates/inventory.tsv` and `templates/PLAN.md`. Step 3 (fold) uses `templates/skill-template.md` and `templates/skill_loader.py`. The file `templates/tool_spec.md` serves both step 3 and step 4 (keep as a tool), while `templates/subagent_response.schema.json` is for step 4 alone. Step 5 (upkeep) uses `templates/CONTRIBUTING-skills.md`. All of them sit in the skill's folder.